Saved Claude for Outlook conversations can be lost through an action taken in a different Office app, if that app shares its storage with Outlook. The same action removes the writing style and whatever Claude has learned about how the user writes, and it does so for all accounts that have used Claude on that device. No recovery is possible afterward, and a confirmation prompt appears first. The action is logging out of the Claude add-in, through More options and then Logout, in Outlook or in that other app.